To see what a well-structured production plugin for Claude Code looks like, a developer can study an example that combines commands, agents, skills and hooks, integrates those components with one another, carries a complete manifest with metadata, and uses a rich skill structure. The plugin-dev toolkit's plugin-structure skill provides this example under the file name standard-plugin.md.